**Should the grader's sites go in my allow-list?**

*I'm using outcomes in Claude Managed Agents and want the grader to open the links in my agent's report. I figured it inherits the agent's `web_fetch`, so which domains should I add for it?*

None, because the outcome grader runs without the web tools. It has no `web_search` and no `web_fetch`, even when both are enabled on the agent whose work it grades. Entries in `allowed_domains` or `blocked_domains` therefore do nothing for the grader, and it cannot open a link or run a search with those tools. Build the domain lists around what your agents need to reach, and don't write grading criteria that depend on the grader looking up a live page.